Submitting, listing, canceling and deleting message batches on Claude Platform on AWS are permitted one by one through IAM. To stop a batch with `POST /v1/messages/batches/{id}/cancel`, a principal needs `CancelBatchInference`; to remove one with `DELETE /v1/messages/batches/{id}`, it needs `DeleteBatchInference`. A new batch sent to `POST /v1/messages/batches` calls for `CreateBatchInference`, and listing through `GET /v1/messages/batches` calls for the plural `ListBatchInferences`. These names sit in the `aws-external-anthropic` namespace, and CloudTrail logs the operations as Data events.